**I keep getting a 404 from `/v1/organizations/claude_code/managed_settings/rbac_groups`. I've triple-checked the URL, so surely the endpoint just doesn't exist?**

It exists, and a `404` here can have two causes unrelated to the path. First, every `GET` to this endpoint must send the beta header below, and omitting it produces a `404`:

```bash
-H 'anthropic-beta: ce-claude-code-managed-settings-2026-10-06'
```

Second, the same `404` comes back when the calling organization has not been enabled for this beta, even if the header is correct. The endpoint lists RBAC Groups with Claude Code managed settings and belongs to the Claude Code Managed Settings API, which is in beta and available only to Claude Enterprise organizations. Add the header exactly as written, and if the `404` persists, check whether your organization is enabled.